A bug in a chess commentary tool traces back to drift: the first request and the resend after a refusal live in different files, and only one was updated. The maintainer wants every call to Claude built in one place, including calls that have no token to send.

One Python helper covers the first request and each fallback credit retry. Fallback credit is a Claude API beta that bills a retry on another model at cache read prices when the retry includes the refusal's token.

```python
client = anthropic.Anthropic()

def send(model, messages, token=None):
    return client.beta.messages.create(
        model=model,
        max_tokens=1024,
        cache_control={"type": "ephemeral"},
        messages=messages,
        fallback_credit_token=token or anthropic.omit,
        betas=["fallback-credit-2026-07-01"],
    )
```

Passing `anthropic.omit` leaves the parameter out of the request. `send("claude-opus-5-5", messages)` therefore makes the original call, and `send("claude-opus-4-8", messages, token)` makes a credited retry. A retry sent with no token is billed at the normal price.